The first step in diagnosing a failed Claude Enterprise MCP tunnel request is confirming that the tunnel client connects to Anthropic, and the method depends on the deployment. With Helm, a pod needs at least one connection to be Ready, so verify that state for every pod. With Docker Compose, run `doctor` and act on the case matching its output, since a passing result has a case to follow too.